An IT administrator has linked a new AI assistant to one company app and is asked whether hooking up more is worth the effort. Jackie Vullinghs, Partner at the venture firm Airtree, offered a direct view in a Q&A with Anthropic: "Claude Cowork's value scales with the number of systems you connect it to." Airtree connected Cowork to most of its daily tools, and Vullinghs said the biggest wins came from making it easy to surface information that had been siloed across those systems. The connections extended to a homemade system too. Vullinghs built a personal CRM with Claude Code and connected it to Cowork through a custom MCP, so others on the team can query it.